**Getting tool arguments that are enforced against a schema**

Code that parses a tool call's JSON often assumes the JSON matches the function's schema. With Claude, the place to get that enforcement is structured outputs on the native Claude API. A request sent through the OpenAI SDK compatibility layer, which lets an official OpenAI SDK call Claude, carries no such guarantee, because the layer disregards the function calling parameter `strict`.